Halfway through a round of customer interviews, Aiko, a product manager for an invoicing tool, is asked by her director how many people have finished and whether anyone has mentioned the new pricing page. She would rather not download files and build a spreadsheet.

If the study runs in Perspective AI, a service for AI-moderated customer interviews, she can ask Claude through the Perspective AI connector. The Claude marketplace listing says that while a study runs, Claude can check completion and trust scores, pull individual transcripts, search across every conversation, and run aggregate analysis "without exporting anything." Aiko can have Claude check completion, search all the conversations for mentions of the pricing page, and open the transcripts of the people who raised it. Aggregate analysis covers the conversations as a group.